**Q: I'm a financial advisor at a small wealth management shop. I assumed Anthropic's guide "The AI investment firm" was only meant for big hedge funds. Am I wrong?**

Yes, the intended audience is wider than that. Anthropic wrote "The AI investment firm" for investment and trading firms of several kinds, and both wealth managers and financial advisors are named among them. The full list of readers it addresses is hedge funds, systematic managers, market makers, digital-asset firms, private equity and private credit firms, venture capital firms, wealth managers, and financial advisors. Hedge funds are one group in that audience, alongside private-market investors, trading businesses and firms that advise clients.